**Keeping `PATH` when setting environment variables (Claude Agent SDK)**

Inherited variables such as `PATH` are lost in a TypeScript application that supplies only its own entries, because those entries become the whole subprocess environment. Copying the current environment first with `...process.env` preserves them. Python code needs no such step, since its entries are layered on top of what the process inherited. The option involved in both languages is `env`, as it works from Python SDK v0.2.127 and TypeScript SDK v0.3.219 onward.

```typescript
options: {
  env: {
    ...process.env,
    CLAUDE_CODE_MAX_SUBAGENT_SPAWN_DEPTH: "1",
  },
},
```